**A warning that a saved Console sign-in will stop working**

A dismissible message in Claude Desktop saying that the saved Claude Console sign-in will stop working after a future update meant that the sign-in's organization was missing from the list. The message included the organization ID that needed adding. It was introduced for third-party deployments on 2026-11-05 in v4.23118.0 and appeared on devices whose profile sets `forceLoginOrgUUID`.